The client result for a Model Context Protocol (MCP) `sampling/createMessage` request carries the generation that the server asked for. It contains four fields: `role`, `content`, `model` and `stopReason`. In protocol version `2026-07-28`, where Sampling is deprecated, the client returns it inside `inputResponses` on the retried request.

```json
{
  "role": "assistant",
  "content": {
    "type": "text",
    "text": "The capital of France is Paris."
  },
  "model": "claude-3-sonnet-20240307",
  "stopReason": "endTurn"
}
```